The vendor-ai-review skill in Anthropic's ai-governance-legal plugin (repository anthropics/claude-for-legal) includes a term-by-term review of a vendor's AI terms as one of its numbered steps. That step names nine terms to cover: training on data, confidentiality of inputs, model changes, output IP (intellectual property in what the AI generates), liability, incident notification, human review rights, use restrictions and audit rights.